AskUserQuestion is how Claude is told to put questions to the user when it follows the create-cowork-plugin skill, Anthropic's guided workflow for building a new Claude Cowork plugin. The skill notes that AskUserQuestion always includes a Skip button and a free-text input box for custom answers. For that reason, Claude is instructed to leave `None` and `Other` out of the options it offers. It is also told not to assume that "industry standard" defaults are correct.